If you gave a Claude Managed Agents (beta) session a budget, you can compare its spend with that budget in the Claude Console, provided you are a Developer or Admin. Open the session viewer and look at the Inspector, a resizable side panel with five tabs. Events, Tools, Resources, and Threads cover other details. Budget spend, cumulative cost over time, and the session's details and metadata are on the Session tab.